**Q: As I understand it, Haiku drops old reasoning and only keeps the most recent turn's thinking. Still true for Claude Haiku 5.5?**

That describes Claude Haiku 4.5, which kept only the latest turn's thinking blocks. Claude Haiku 5.5 keeps the thinking blocks from all earlier assistant turns in context, and they count as input tokens.

Expect multi-turn conversations to grow for two separate reasons. The newer tokenizer makes the same text count as approximately 30 percent more tokens than on Claude Haiku 4.5, and the retained thinking blocks add input on top of that. The total is therefore higher than the tokenizer change alone explains. To remove older blocks from a long conversation, use the feature called thinking block clearing.